"Deprecated" and "Beta" are two status labels on Claude Desktop configuration keys for third-party (3P) deployments. "Deprecated" means that on third-party deployments Claude Desktop no longer reads the key and ignores any value set for it, so the key should be removed from the configuration. "Beta" says that the feature which the key configures is in beta.